`--certificate-oidc-issuer` and `--certificate-identity-regexp` are the two cosign flags that describe the expected signer of a Claude Enterprise MCP tunnel release. The verification script, which needs cosign 3 or later, sets them once as shell arguments and passes them as `"$@"` to both `cosign verify` and `cosign verify-attestation`.

```bash
set -- \
  --certificate-identity-regexp '^https://github\.com/anthropics/(mcp-gateway|tunnel)/\.github/workflows/publish\.yml@refs/heads/main$' \
  --certificate-oidc-issuer https://token.actions.githubusercontent.com
```

The regular expression may be replaced. Should the signing identity change, the MCP tunnel releases page gives the new value for `--certificate-identity-regexp`.